# Postmortem: The Travel Assistant That Paused at Checkout

**Summary.** In this illustrative incident, a trip-planning assistant built on the Claude API stalled whenever a conversation moved from browsing to booking.

**Background.** The assistant used structured outputs, the Claude API feature that makes a response follow a supplied schema. That choice was sound. In free text, the itineraries would have come with a preamble and would have needed parsing, and those are the conditions under which structured outputs is the better option. The feature has its own latency cost: a schema that is new or changed waits once while it compiles.

**Cause 1: a format switch inside the conversation.** Browsing turns used an itinerary format, and the booking turn swapped in a different one. Changing the format mid-conversation invalidates the prompt cache, the stored prefix of the conversation that earlier turns had been reusing. A changed schema also has to compile, so the booking turn could pay twice.

**Cause 2: schemas assembled at request time.** The booking schema was built from each traveller's selected options, so it differed from one request to the next. Each variant counted as new and waited for compilation. Even a repeated variant was not guaranteed to be ready, because a compiled schema remains cached only for a while after it was last used.

**Actions.**

- Define one fixed schema that serves both stages, and keep it for the whole conversation.
- Stop generating schemas per request.
- Hold the tool set stable as well as the schema.
- Run the eval, the team's scored test tasks, on the merged format before release.